**Is there a way to make people confirm a new phone or browser before it can reach Claude on their computer from afar?**

Yes, that's the Require Trusted Devices setting in Organization settings. It's among the admin settings that apply to the new unified Claude experience on Enterprise plans, where members can link a computer through the Claude desktop app and move work between desktop, web, and mobile. With it on, members must verify each new device before that device can connect remotely to Claude on their computer. To block web, mobile, and scheduled tasks from linked computers altogether, turn off Computer access instead.